Each evening, a houseplant wholesaler's agent emails a recap of its work to the buyer. The Python code copies only the text parts of each reply. Some recaps include lines like "Next, I'll check the supplier," while others jump from lookup to lookup with no commentary.

One explanation lies in how notes are delivered. In a Claude API tool loop with thinking turned on, a note that `claude-opus-5-6` writes before calling a tool has two possible forms: it appears as text, or it appears as thinking when it is a progress update. A text-only filter drops the second kind.

With `thinking={"type": "adaptive", "display": "summarized"}`, the recap can gather both:

```python
for block in response.content:
    match block.type:
        case "thinking" if block.thinking:
            recap.append(block.thinking)
        case "text":
            recap.append(block.text)
```

This version also brings the rest of the summarized reasoning into the email.